Migration day is near for a patent-summary tool. It's leaving Claude Models on Google Cloud for Microsoft Foundry (hosted on Anthropic), and the developer needs to know whether the code that catches declined requests must cover a new set of models.

It doesn't. Classifier refusals, the HTTP 200 responses returned when a safety check declines a request, are available through the Messages API on Microsoft Foundry (hosted on Anthropic) for the same twelve models as on Google Cloud:

- Claude Fable 5.2, 5.1 and 5
- Claude Mythos 5.2, 5.1 and 5
- Claude Opus 5.6, 5.5 and 5
- Claude Sonnet 5.6 and 5.5
- Claude Haiku 5.5

The tool keeps checking whether `stop_reason` is `refusal` before it reads the content, and keeps counting refusals separately, because error rates don't include them. The match holds for the Anthropic-hosted option only. Microsoft Foundry (hosted on Azure) lists five models.